**Weird one. Our Docker Compose upgrade of self-hosted Claude Managed Agents finished with zero errors, but every setting we customized is back to its default. Surely the server would complain about missing config?**

It doesn't. When the settings file, `compose.config.yaml`, wasn't carried over, the server starts with default settings and gives no warning.

Copy the file yourself if `keep-names.sh`, the script that records your database and volume names in `.env`, failed or didn't run the first time. From the old Compose directory, run this with the full path of the new Compose directory in place of `<new-directory>`:

```bash
cp compose.config.yaml "<new-directory>/"
```

The copy replaces whatever version of the file was in the new directory. Any edits you made there for the new release have to be redone afterward.